**Q: Research Roadmap in Claude for Legal hands me authorities I can cite straight into a clinic memo, right?**

No. Research Roadmap gives you leads, not citations; Anthropic's Claude for Legal README describes the output as "leads, not cites." The agent sits in the `legal-clinic` plugin, and you run it with `/legal-clinic:research-start`. It suggests three kinds of starting point: statutes to check, case law areas, and Westlaw search terms. Use those suggestions as a plan for where to look. Outputs from the Claude for Legal plugins are drafts for attorney review, and a lawyer reviews, verifies and takes professional responsibility for anything that goes out.